Suppose identical prompts register higher token counts after a move to a newer Claude model, and a per-token spreadsheet suggests that the upgrade costs more. An increase of about 30% is expected when the move crosses into Claude 4.7 and later models, where the same text costs that many more tokens. The per-token view penalizes those models by construction. The comparison that answers the budget question is cost per solved task, worked out for both the old model and the new one.